A developer has inherited an old billing system with no handover notes. Before she proposes any changes, she wants to know how big it is, how tangled, and how risky. The `/code-modernization:modernize-assess` command, part of Anthropic's code-modernization plugin for Claude Code, is built for that question. Its description reads "What am I dealing with?", and it covers inventory, complexity, technical debt, security and a recommended modernization pattern.

The command accepts arguments in one of two shapes: `<system> [--show-secrets]` for a single system, or `--portfolio <parent-dir>` for a directory that holds many systems. She has one system, so she names it:

```
/code-modernization:modernize-assess billing
```

The plugin itself is installed inside Claude Code with:

```
/plugin install code-modernization@claude-plugins-official
```